**Q: Tool failed. Skip the result, or report it to Claude Fable 5.1 somehow?**

Report it. In a Claude Fable 5.1 agent loop, a failed call is answered with a `tool_result` block just like a successful one. Use the same `tool_use_id`, describe the problem in `content`, and set `is_error`. For a file-reading tool asked for a path that isn't there, where `block` is the `tool_use` block and `path` is the argument it supplied, the Python looks like this:

```python
tool_results.append(
    {
        "type": "tool_result",
        "tool_use_id": block.id,
        "content": f"File not found: {path}",
        "is_error": True,
    }
)
```

This block joins the list of successful results from that turn, and the whole list goes back in the next user message.